In the Claude for Manufacturing plugin, the plant profile is written by the `onboarding` skill and includes a `### Systems` section. A system listed there as `file` is file-based, meaning skills work from its exports. The plugin's shared reply rules, `shared/replies.md`, treat that listing as the plant's decision, recorded at onboarding. Such a system is not regarded as "waiting to be connected".